A construction project coordinator keeps a separate Webex space for each job site, a space being where a group's messages are kept. She wants to see which operations for conversations and spaces Claude gains from the Webex Suite MCP, which the Claude marketplace lists as Webex for Claude. Among its tools, the following concern messages and spaces:

```
webex-get-message
webex-search-messages
webex-get-space
webex-search-spaces
webex-manage-space
webex-manage-membership
```

The listing's messaging description covers searching across all of a user's Webex spaces and messages, reading or sending messages, and creating and managing spaces without opening Webex. For a new site, she could adapt the listing's sample prompt "Create a new space called 'FY27 Planning'" with the site's name.